**Q: If the MCP route is closed for my SSO organization, is there any other way for a Claude Managed Agents agent to reach Sentry?**

There is, at a cost. The Sentry autofix quickstart in anthropics/claude-quickstarts notes that Sentry's REST API does accept `Bearer` for org auth tokens. An agent can call that API from the sandbox with an `environment_variable` vault credential in place of MCP, once `sentry.io` is listed in the environment's `allowed_hosts`.

Such an agent has no MCP tools, which means it loses Seer, Sentry's root cause analysis. An earlier revision of the Sentry triage quickstart shows the pattern, and you can view it in the repository with:

```bash
git show 97c825e:managed-agents/sentry/README.md
```